**Does a streaming application need to change the tool defaults?**

Most applications that stream Claude tool calls can leave the settings alone, because the Claude API's standard behavior, with JSON validation of the arguments, serves them well. A change makes sense when more responsiveness is required and argument chunks should arrive at the speed Claude produces them. An application in that position gives up the API's validation, handles malformed JSON itself, and enables fine-grained tool calling.